On `session.status_terminated`, a Claude Managed Agents (beta) client that follows dynamic workflow runs stops reading the event stream without consulting its set of open runs. This differs from `session.status_idle`, which ends the loop only with stop reason `end_turn` and no run open. A run ended by the session being archived or terminated gets no ending notice and no agent turn; this event follows instead. In TypeScript:

```typescript
loop: for await (const event of stream) {
  switch (event.type) {
    case "session.status_terminated":
      break loop;
  }
}
```